`inferenceStreamIdleTimeoutSec`, the stream idle timeout key of Claude Desktop on third-party (3P) for the LLM gateway provider, overrides a related Claude Code setting. While the key is set, it takes priority over `CLAUDE_STREAM_IDLE_TIMEOUT_MS` in Claude Code's managed settings. The precedence covers sessions that the Claude Desktop app starts. The key is measured in seconds, accepts 300 to 1,800, and has existed since version 1.44121.1.